# Annotated walkthrough: two groups, one stale member

An administrator of a Claude Enterprise (claude.ai) organization wants to know whether people who changed teams still sit in powerful groups. The Admin API supports the review.

**Choosing the groups.** She lists the groups and writes down each one's `id`, `name`, and `role_ids`. The `role_ids` show which roles a group carries, and two groups turn out to carry a sensitive role: Support leads and Platform admins.

**Reading the members.** For each of the two, she pages through the member list with a key that has `read:rbac_groups`:

```
GET /v1/organizations/rbac_groups/{rbac_group_id}/members
```

Comparing the emails with the identity provider's roster shows that one person should be in neither group.

**Support leads.** This group did not come from the identity provider, so one request fixes it:

```
DELETE /v1/organizations/rbac_groups/{rbac_group_id}/members/{user_id}
```

Her Enterprise Admin API key needs `write:rbac_groups` for this call. The same scope covers adding members and creating, renaming, or deleting groups.

**Platform admins.** This group has `source_type: "scim"`, which means the identity provider provisioned it and owns both its name and its membership. No scope lets the Admin API edit it, so she removes the person in the identity provider.

**A follow-up idea.** She considers narrowing the sensitive role itself. Custom roles can only be read through the API, so that edit belongs in claude.ai organization settings.